**How to Start Working with GitLab from Claude Code**

The GitLab plugin, found in the Claude plugin marketplace, links Claude Code straight to your GitLab instance. Its purpose is to let you handle repositories, merge requests, CI/CD (continuous integration and delivery) pipelines, issues and wikis while staying in your Claude Code workflow. The steps below follow the usage described in its marketplace listing.

**Step 1: Identify your instance.** Both kinds of GitLab deployment are supported. The plugin works with GitLab.com, and it also works with self-managed GitLab instances, meaning installations that an organization runs for itself.

**Step 2: Install the plugin.** Installation is the first of two conditions for use.

**Step 3: Authenticate.** The second condition is authenticating with your GitLab account. Natural-language work with your projects becomes available once both are complete.

**Step 4: Ask in plain language.** The listing suggests four prompts to try, each touching a different part of a project:

- To see pending code changes, type "show me open merge requests in my project".
- To check on automated jobs, ask "what's the status of the latest pipeline".
- To record a defect, say "create an issue for the authentication bug".
- To review history, enter "list recent commits on the main branch".

Three of these examples retrieve information from GitLab, and the issue prompt creates something new in the project.